Why does Anthropic restrict how much an organization can call the Claude API? One reason is to reduce misuse, and the other is to manage the API's capacity. A design goal goes along with these reasons: abuse should be blocked while ordinary customer usage patterns are disturbed as little as possible. The mechanisms that carry this out are the API's limits, namely spend limits on monthly cost and rate limits on request volume.